# Worked example: limiting the Claude web fetch tool

Suppose a developer wants a request to the Claude Messages API to fetch pages from a single domain, at most three times, with citations on. The `WebFetchTool20250910` entry looks like this:

```json
{
  "type": "web_fetch_20250910",
  "name": "web_fetch",
  "allowed_domains": ["example.com"],
  "max_uses": 3,
  "max_content_tokens": 10000,
  "citations": {"enabled": true},
  "allowed_callers": ["direct"]
}
```

`type` and `name` have the fixed values shown. Everything else is optional.

- `allowed_domains` lists the domains to allow fetching from. A companion list, `blocked_domains`, names domains to block.
- `max_uses` is the maximum number of times the tool can be used in the API request, so three here. The smallest valid value is 1.
- `max_content_tokens` bounds the tokens spent on including web page text in the context, and its minimum is also 1. The figure of 10000 is approximate, and it would not apply to a fetched PDF or other binary content.
- `citations` has to be switched on explicitly, because citations for fetched documents are disabled by default.
- `allowed_callers` is an array drawn from four values: `"direct"`, `"code_execution_20250825"`, `"code_execution_20260120"` and `"code_execution_20260521"`. A custom `Tool` accepts the same field with the same values.

The entry omits `url_sources`, the option that decides which sources contribute to the set of URLs the tool may fetch. As a result, every source contributes.

If the developer also needed to bypass cached content, the relevant version is `WebFetchTool20260309`, which Anthropic's reference describes as the web fetch tool with a `use_cache` parameter for that purpose.